# Recommendations and rulings on the intake form

In Anthropic's claude-for-manufacturing plugin, the `customer-inquiry-intake` skill turns a request for quote into an intake form that carries a bid recommendation. Version 7 of the form's contract treats that recommendation as advice that should exist early and be candid about its limits, while the ruling belongs to an estimator.

Open questions to the customer are never grounds for withholding `recommendation`. The skill scores on what is known, sets `recommendation_provisional: true`, and uses `would_change_recommendation` to name the specific answers that would move the result. A null value therefore has a narrow meaning: the skill could not score at all. It does not signal waiting.

Gaps in the plant's own data are disclosed as well. Without a capability profile, the recommendation is constraint-free. Without cost history, it rests on capability and dates alone. Each caveat is written as prose in `recommendation_reasoning`; neither is expressed as a flag.

A recommendation can move when answers arrive, so an estimator's confirmation covers only what was shown. The field `bid_decision_basis` preserves the recommendation that was ruled on. Should re-scoring later alter it, for the whole inquiry or a single line, the confirmation lapses: `bid_decision_state` and the affected line's `line_bid_decision` return to `draft`, `bid_decision_reset` describes the change, and Gate 2 of the RFQ-to-quote chain is put to the estimator again, naming it. The contract's phrasing is that "a stale yes never quotes a line that has since flipped."

Declines behave differently at both ends. Re-scoring does not reset one, and reopening it counts as a new decision. Nor can the skill or a timeout produce one: `inquiry_state`, which tracks the inquiry's life cycle, lacks any `closed` or `declined` value, and only an estimator writes `bid_decision_state: declined`.